**Timeline: when age starts to exclude a source in discover-brand**

The discover-brand skill of Brand Voice, Tribe AI's plugin for Claude Cowork, uses hard recency cutoffs in addition to its soft recency scoring. Their purpose is to keep stale content from polluting discovery, and they take effect at only one stage.

**Phase 1, broad discovery.** All sources are collected. Age removes nothing yet.

**Phase 2, triage.** Every source is still present, whatever its date.

**Phase 3, deep fetch.** Here the cutoffs apply, filtering what gets fully retrieved and analyzed. The rule depends on the category:

- AUTHORITATIVE sources (official, approved brand documentation) face no hard cutoff. An official brand guide stays valid at any age unless a newer version explicitly supersedes it.
- OPERATIONAL sources (the brand in practice, such as templates), CONVERSATIONAL sources (implicit voice, such as call transcripts) and CONTEXTUAL sources (background, such as industry reports) are excluded once older than 12 months. One exception exists: when zero sources in a category fall inside the 12-month window, the single most recent source in that category is included and flagged as potentially stale.
- STALE sources (outdated content superseded by newer versions) are excluded entirely.

**In the discovery report.** STALE sources are listed for reference only. Any non-AUTHORITATIVE source older than 12 months is flagged.

A separate rule governs disagreement. If two sources conflict, the more recent one wins, unless the older one is explicitly marked as the "official" guide. Claude is also told always to prefer the most recent version of any document.